# The Four Lifecycle States of a Claude Model

Anthropic retires older Claude models as safer and more capable ones launch, and it describes each model's position with one of four terms.

An **Active** model is fully supported and recommended for use. A **Legacy** model no longer receives updates and might be deprecated in the future. A **Deprecated** model still functions but is no longer recommended; Anthropic names a recommended replacement for it and assigns a retirement date. A **Retired** model is unavailable, and requests to it fail.

The difference between the last two states matters most in production. A deprecated model continues to answer requests, but it is likely to be less reliable than an active one. Workloads that need the highest level of support and reliability belong on active models. A retired model does not answer at all: on the Claude API, the Messages API returns a 404 `not_found_error`.

Two models hold the Deprecated state on Anthropic-operated platforms such as the Claude API. `claude-opus-4-5-20251101` was deprecated on November 23, 2026 and has a retirement date of January 22, 2027. `claude-mythos-preview` was deprecated on June 9, 2026, and its retirement date is still to be announced.

Retirement is announced ahead of time. For publicly released models, Anthropic gives at least 60 days' notice. The announcement appears on Anthropic's model deprecations page, and customers with active deployments of the affected model on the Claude API also receive an email.